**Am I right that Anthropic expects you to build agents on the API and use the Workbench for trying out prompts?**

Yes, that matches how Anthropic's AI agents solutions page splits the work. Developers build agents and workflows with Anthropic's API, and they test and refine prompts in the Workbench, which the page presents as the place for prompt iteration. Anthropic describes the goal as integrating Claude's capabilities into your apps so that you "deliver production-grade agents faster." The same list also mentions building frontier capabilities into agents and enabling any developer to build AI agents.